**Telling Claude Code auto mode which locations and targets are sensitive**

To have Claude blocked from opening a particular data location, copying from it, or passing its data to an excluded audience, list it as a sensitive data location. Protected IaC (infrastructure-as-code) scopes and sensitive remote targets can similarly be narrowed to concrete names, and some default blocks rely on them. In Claude Code these listings are environment entries, and they inform the auto mode classifier, the model that evaluates actions on your behalf in the `auto` permission mode.